**How to give selected teams Claude Code cloud sessions or Remote Control on Claude Enterprise**

On Claude Enterprise accounts, Claude Code cloud sessions and Remote Control are permissions within custom roles, the roles whose permissions an organization edits in its admin settings. That arrangement allows a staged rollout, in which only the teams that are ready receive a feature rather than the entire organization at the same moment.

1. Decide which teams are ready for cloud sessions, for Remote Control, or for both, and identify the custom roles that those teams hold.
2. Open admin settings and edit one of those custom roles. This is where the two permissions are set.
3. Find Claude Code cloud sessions and Remote Control on the role's Capabilities tab and set them as that role needs. Repeat for each other role that should have access.
4. When you turn either feature on in admin settings, expect a request for confirmation. It lists the custom roles that have the permission in question.
5. Read that list before confirming. Its purpose is to show who will get access before the access is granted, so compare it with the teams you chose in step 1.

The confirmation applies to both features: turning on cloud sessions triggers it, and so does turning on Remote Control.